# How to give Claude a weather lookup with the Python Claude Agent SDK

This guide builds a custom tool, meaning a function of your own that Claude can call, and connects it to a query.

**Step 1: define the tool.** The `@tool` decorator plays the role that the `tool()` helper plays in TypeScript. A tool consists of a name, a description, an input schema and a handler, and the handler is the async function under the decorator.

**Step 2: declare the inputs.** A plain dict from names to types, such as `{"latitude": float}`, is enough, because the SDK turns it into JSON Schema. Wrap a type in `Annotated` when you want Claude to see a description for that field.

**Step 3: wrap the tool in a server.** `create_sdk_mcp_server` builds an MCP server that lives inside your application, with no second process to launch.

```python
from typing import Annotated, Any
from claude_agent_sdk import tool, create_sdk_mcp_server

@tool(
    "get_temperature",
    "Get the current temperature at a location",
    {
        "latitude": Annotated[float, "Latitude coordinate"],
        "longitude": Annotated[float, "Longitude coordinate"],
    },
)
async def get_temperature(args: dict[str, Any]) -> dict[str, Any]:
    return {"content": [{"type": "text", "text": "..."}]}

weather_server = create_sdk_mcp_server(
    name="weather", version="1.0.0", tools=[get_temperature]
)
```

**Step 4: register and pre-approve.** Hand the server to `query()` through its options, and add the tool to your allowed tools so that its calls are approved in advance. The allowed name has the form `mcp__{server_name}__{tool_name}`, where `{server_name}` is the key you give the server.

```python
from claude_agent_sdk import ClaudeAgentOptions

options = ClaudeAgentOptions(
    mcp_servers={"weather": weather_server},
    allowed_tools=["mcp__weather__get_temperature"],
)
```

Removing a built-in tool from Claude's context is a different job. For that, pass a `tools` array that names only the built-ins you want to keep.